**`status: held` in a Daily brief run record**

`status: held` appears in a run record of the Daily brief quickstart, a scheduled Claude Managed Agents deployment, when the post could not reach its destination. Run records are kept in the state store at `/mnt/memory/state/`, next to bookmarks, the ledger and notes. After a held run, nothing else in that store has changed, and this is by design.